With only a browser open on a borrowed computer, the developer of a wedding-planning app learns that his seating-chart agent is wiping guest lists. Assembling an HTTP request from memory feels slow and risky.

The console on his self-hosted Claude Managed Agents server may offer a button for this. If that console shows risk detection, an agent that isn't archived or already paused can be paused there. He opens the agent under **Agents** and checks its ID in the URL to be sure he has the right one. Then he clicks **Pause agent** and confirms.

A pause ends the sandboxes of the agent's sessions, idle ones included, and unpausing doesn't restore their processes, logs, or files outside a `/workspace` volume. If the console doesn't show risk detection, he sends a `POST` to `$ANTHROPIC_BASE_URL/v1/agents/<agent_id>/pause` instead.